**`codeSessionRetentionIncludeSshAndWsl`: update devices before deploying it**

`codeSessionRetentionIncludeSshAndWsl`, the Claude Desktop key that deletes idle SSH and WSL Code sessions, was added in v18.19841.1 (2026-12-01) and should go into a device profile only after all devices are updated. Older versions do not know the key. On Linux, an older version can refuse a profile that contains an unknown key. On Windows, an older version refuses a profile that contains only unknown keys. The settings made in Setup then stop applying too.